**Turning on 30-day retention from the Anthropic model cards**

AWS's Anthropic model cards hold the instructions for turning on 30-day data retention for Claude Opus 5.6 on Amazon Bedrock: open the model's card and follow what it says. The step matters for accounts that have data retention turned off and aren't confirmed for zero data retention, since Amazon Bedrock rejects their requests to Claude Opus 5.6.